Asking the beta Access Transparency transparency log for a tile position that the tree has not yet reached yields `404`. Asking with a badly formed address is a different error: a malformed level, index or partial-tile width yields `400`. One more source of `404` is an outdated partial tile whose full form now exists. The Compliance API applies these rules equally to hash tiles at `tile/{level}/{index}` and to entry bundles at `tile/entries/{index}`, both under `/v1/compliance/transparency_log/`.